Pub-quiz hosts paste their questions into an app, and an agent checks each answer online. Tonight's round covers volcanoes and tomorrow's may cover opera, so the developer cannot write down the sites in advance.

A Claude Managed Agents environment, the sandbox configuration that sessions run in, has two networking modes. In `limited` mode, `web_search` and `web_fetch` reach only the hosts named in `allowed_hosts`, which suits jobs with a known set of sites. The quiz checker is the case for the other mode, `unrestricted`.

That mode has a cost. It grants full egress, meaning outbound network access, to the whole sandbox and not only to the two web tools. Secrets and sensitive files should therefore stay out of such a sandbox. An assistant setting this up in TypeScript for someone else should offer `unrestricted` with that warning and let the user decide.